Retrying failures at higher effort is a Claude API lever with one prerequisite: a usable failure signal such as tests, a checker or a validator. All tasks run at a low `output_config.effort` level (on models exposing it), and only those flagged as failed run again at a higher level. In Anthropic's coding runs this cost a little over half as much as using the higher level throughout, counting the failed cheap attempts, and it matched or slightly exceeded that pass rate. Adopt it for the saving, since the lift is slight, and include the checker's cost and the doubled wall-clock time on failures.